After reading a week of session logs, a QA lead sees her coding agent skip a test phase twice and reach for the wrong tool once. She starts sketching an orchestrator to force the correct order. Twilio's Michael Carpenter had the same impulse when he analyzed his Claude Code sessions on the Feature Factory, his pipeline that turns an idea into specs, tests, code and documentation. He found a handful of friction events: misdiagnosing a failure, skipping a validation phase, using the wrong tools. His first instinct was more infrastructure, such as a queue runner, retry logic or orchestration. He said the actual fix was a 40-line markdown file. It named the specific tools to use, said "do not skip live call phases," and specified per-phase retry budgets. According to Carpenter, every one of those friction events could be solved by encoding domain knowledge into the prompt.